# How to find and add VistaPrint in Claude, and read its tool list

**Step 1: Open the listing.** The VistaPrint plugin is listed in the Claude marketplace at claude.com/marketplace/plugins/vistaprint. The line under its name reads "Create custom printed products".

**Step 2: Check the uses described.** The listing says VistaPrint can help with three kinds of job. One is getting ready for an event with signage and displays. Another is making gifts and giveaways for a company's employees and customers. The third is dressing a team in custom apparel, with branded t-shirts, polos, sweatshirts and jackets given as examples.

**Step 3: Review the tools.** Sixteen tools appear under the listing's "Tools" heading. They are presented there alphabetically, but sorting them by the word that their names share makes them easier to remember:

| Word in the name | Count | Tools |
|---|---|---|
| product | 5 | `configure_product`, `product_details`, `refine_product_selections`, `request_product_selection`, `search_products` |
| document | 3 | `create_document`, `edit_document`, `get_document` |
| asset | 3 | `remove_asset_background`, `search_assets`, `upload_asset` |
| none of these | 5 | `add_to_cart`, `get_price`, `list_projects`, `render_preview`, `search_templates` |

Two similar names differ in their ending: `refine_product_selections` is plural, while `request_product_selection` is singular. Three names begin with `search_`, for assets, products and templates.

**Step 4: Add the plugin.** Select the "Add to Claude" button on the VistaPrint listing page, which opens in a new tab.